**Huge generated files on Claude Sonnet 5.6 batches**

*We use the Message Batches API to generate very large synthetic test datasets, and we want each response to be far longer. I heard a beta raises the output ceiling. We're on Claude Sonnet 5.6, so can we just switch it on?*

Not on that model. The beta you heard about is `output-300k-2026-03-24`, and it lifts the `max_tokens` cap to 300,000 for message batches. It applies only on supported models, and Claude Sonnet 5.6 is not one of them. Moving to Claude Opus 5.6 would not help, because that model is excluded too.

To use the higher cap, run the batch on a supported model. In the Claude Go SDK, you then create it through `client.Beta.Messages.Batches` and list the beta name in the `Betas` field of `BetaMessageBatchNewParams`.